**`auto_raise` inside a `spend_summary`**

The `auto_raise` field of a `spend_summary`, the per-member effective-limit row in a Claude API spend limit increase request, mirrors the `auto_raise` of the limit that `spend_limit_id` identifies. It is `null` unless two conditions hold: the row's `source` is the member's own per-user limit (type `user`), and that limit has an automatic raise. Only a Claude Enterprise member's per-user limit can have such a raise, which is set when an increase request is approved automatically.